**`client.Beta.Agents.Delete` is undefined in my Go project. Typo on my end?**

It isn't a typo. Anthropic's Go SDK (anthropic-sdk-go) has no `Delete` method on the beta `client.Beta.Agents` resource. Its methods are `New`, `Get`, `Update`, `List` and `Archive`, so archiving is what the resource offers instead.

```go
// body is an anthropic.BetaAgentArchiveParams
agent, err := client.Beta.Agents.Archive(ctx, agentID, body)
```

`Archive` takes a context, the agent's ID string and an `anthropic.BetaAgentArchiveParams` body. It sends a POST request, not a DELETE, to /v1/agents/{agent_id}/archive. The result is an `*anthropic.BetaManagedAgentsAgent` plus an error, the same agent type that `New`, `Get` and `Update` return.